Nadia maintains an open-source library and wants a second look at each change she makes. Her concern is that a reviewer able to edit files might change her code while inspecting it.

Anthropic's "Skills explained" guide, dated March 5, 2026, gives an example built for this. It suggests creating a code-reviewer subagent. A subagent is a specialized AI assistant with its own context window, system prompt and tool permissions, available in Claude Code and the Claude Agent SDK. The reviewer gets access to the `Read`, `Grep` and `Glob` tools but not `Write` or `Edit`. According to the guide, when code is modified, Claude automatically delegates to this subagent for quality and security review. Because `Write` and `Edit` are withheld, the review runs without risking unintended code changes. Nadia would grant those three tools and leave the other two out.